A junior lawyer at a record label is preparing a request to pull a fan video that samples one of the label's songs. He has concluded that the use probably isn't fair use, and he wonders whether his sworn statement covers that judgment too.

According to the takedown skill in the ip-legal plugin of `anthropics/claude-for-legal`, it does not. The perjury statement in a DMCA takedown notice, required by §512(c)(3)(A)(vi), applies to two things: the accuracy of the identification and the sender's authority. It does not apply to the fair-use determination itself.

That limit does not remove his exposure. The skill adds that liability under 17 U.S.C. §512(f), which covers knowing material misrepresentations, reaches both. Its send mode therefore also runs a separate fair-use gate earlier, and a conclusion of "debatable" or "likely" fair use stops the draft and routes the matter to attorney review.